**Can the siege judge in math-proof declare the run done and set a stronger goal at the same time, so both get recorded?**

No. In `/math-proof:siege`, once the [GOAL] claim is established, the judge (the sub-agent that plans each round) either concludes or raises the goal to a more significant statement, and never does both in one step. Concluding means writing the round's DONE file, `DIR/round{r}_DONE.md`. A step that raises the goal writes no DONE file, because a raised goal is settled by a wave of worker queries and not by concluding. The timing also differs: a conclusion comes after the audit wave where the audit rule applies, while a raise need not wait for the audits.